**Code review: a handler for Claude's bash tool calls**

The submitted Python SDK code handles a response from `claude-opus-5-6` with the bash tool (`bash_20250124`) enabled. Here `bash_session` is the application's wrapper around a persistent shell.

```python
content = response.content[0]
result = bash_session.execute_command(content.input.get("command"))
```

**Comment 1: don't assume one block.** A response can open with text or hold several tool calls. Loop over `response.content` and select blocks whose `type` is `"tool_use"` and whose `name` is `"bash"`.

**Comment 2: restart is unhandled.** When `restart` is set in the input, the session has to be replaced: kill the process, wait, start another. Return a confirmation as the result.

**Comment 3: results need IDs.** Every `tool_use` block gets exactly one `tool_result`, linked through `tool_use_id`. All of them travel together in the next `user` message.

Suggested revision:

```python
tool_results = []
for content in response.content:
    if content.type == "tool_use" and content.name == "bash":
        if content.input.get("restart"):
            bash_session.restart()
            result = "Bash session restarted"
        else:
            command = content.input.get("command")
            result = bash_session.execute_command(command)

        tool_results.append(
            {"type": "tool_result", "tool_use_id": content.id, "content": result}
        )
```

**Comment 4: nothing goes back to Claude.** Follow up with `client.messages.create`, again passing `tools=[{"type": "bash_20250124", "name": "bash"}]`. The messages are the original user turn, the assistant turn containing the `tool_use` blocks, and a user turn whose content is `tool_results`. Claude then asks for another command in the same session or finishes its answer, so wrap the handler in a loop that continues while `stop_reason` is `tool_use`.